Margin, rates, hours and the cost build-up must never reach a customer's copy, so a quoting run can leave two files sharing one reference: `quote-Q-EXAMPLE-MEDICAL-4402A-01.docx`, limited to the sendable block's contents, and `cost-sheet-Q-EXAMPLE-MEDICAL-4402A-01.xlsx`, which carries the internal figures. The same naming pattern, type plus reference, gives `NCR-2026-0141.docx`, and the reply has to name each file. Both the separation and the naming come from `shared/replies.md` in the Claude for Manufacturing plugin.